Working inside the company dev container, Yusuf doesn't want the formatter plugin that his repository's settings turn on. He tries deleting its catalog with `claude plugin marketplace remove` and gets a failure message that names a directory under `/opt`.

That marketplace comes from a plugin seed, a plugins directory built into the image ahead of time. Claude Code treats seed marketplaces as read-only. It never writes to the seed, and it forces `autoUpdate` off for them. Running `claude plugin marketplace update <name>` on a seed marketplace fails, as does `remove` without `--scope`, and the message names the seed directory.

When the repository's settings enable a seed plugin, the way to opt out is `claude plugin disable`, not removing the marketplace. Yusuf runs that command for the formatter plugin and leaves the marketplace registered.